`/mnt/session/outputs/` is the sandbox directory where an agent in Claude Managed Agents (beta) writes its output files. They are retrieved through the Files API in two steps: list files with the session ID as `scope_id`, then download by file ID. With the Python SDK:

```python
files = client.beta.files.list(scope_id=session.id, betas=["managed-agents-2026-04-01"])
for file in files:
    print(file.id, file.filename)

if files.data:
    content = client.files.download(files.data[0].id)
    content.write_to_file("/tmp/output.txt")
```